Which model a conversation comes from determines whether its reasoning survives a move to Claude Fable 5.2 or Claude Mythos 5.2. Coming from most models, the reasoning stays. Swapping Claude Mythos 5.2 for Claude Fable 5.2, or the reverse, also leaves it in place. The Claude API drops the reasoning when the conversation arrives from Claude Opus 5.6 or Claude Sonnet 5.6.